A developer of an invoice-matching tool copied her old "how hard should the model think" setting straight into her Claude Opus 5.6 configuration. She assumed that the same label would produce the same behavior as before.

That setting is effort, set with `output_config.effort` in the Messages API (`outputConfig.effort` in Java and PHP, `OutputConfig.Effort` in C# and Go). A given level doesn't represent the same amount of thinking on every model, so a value tuned elsewhere needs retesting.

The recommended method for Claude Opus 5.6 is to begin at `medium` and try several levels. She can take a sample of her own invoices, run it at `medium`, rerun it at another level such as `high`, and compare quality, cost, and latency before she settles on one.